# Timeline: a beta Bedrock API session with an S3 resource whose sandbox does not start

This sequence follows one session in the beta Bedrock API that has an `s3_mount` resource. The same behavior applies to a session with an `s3_object` resource.

**Creation.** The client sends `POST /anthropic/v1/sessions` with `initial_events`. The request makes an attempt to start the sandbox and does not wait for the outcome.

**The sandbox fails to start.** The session is created anyway. Whatever messages it accepted in `initial_events` are kept, and the client should not send them a second time.

**Looking for the cause.** The client reads the session's events, either as a list or as a stream.

```
GET /anthropic/v1/sessions/{session_id}/events
GET /anthropic/v1/sessions/{session_id}/events/stream
```

In a session like this one, `session.error` events report a mount or copy that failed, or a `working_directory` that cannot be created. Those are not the only possibilities, because the events can report other causes.

**A new message.** Later the client calls Send Events, `POST /anthropic/v1/sessions/{session_id}/events`. No sandbox is running, so the request tries to start one. The exception would be a request holding only `user.interrupt` events, which makes no such attempt.

**A second failure.** Since the session has an S3 resource, Send Events does not wait for the sandbox. Should the sandbox again fail to start, the request still succeeds, the accepted messages are kept, and the client should not resend them.